**Evidence base for the model-switch rules**

How widely were the Claude API's rules for replaying `thinking` blocks across models observed? Four models took part: Claude Opus 5 (`claude-opus-5`), Claude Opus 5.5 (`claude-opus-5-5`), Claude Fable 5 (`claude-fable-5`) and Claude Fable 5.1 (`claude-fable-5-1`). The observations also spanned both ways of handling an edited conversation history, so a developer using either one is covered for these models. Those two modes, `"error"` and `"drop_block"`, are the values of `prefix_mismatch_behavior`.